**Limiting how much of a fetched page enters the context**

A long web page can add a lot of text to an agent's context. Claude Managed Agents, used with the `managed-agents-2026-04-01` beta header, lets you put a ceiling on the amount of page content that a fetch contributes. Give a positive integer on the `web_fetch` entry of the agent toolset's `configs`; the setting does not apply to `web_search`. Its name is `max_content_tokens`, shown in this Python config entry next to a domain list:

```python
{
    "name": "web_fetch",
    "blocked_domains": ["ads.example.com"],
    "max_content_tokens": 50_000,
}
```